**Questions and answers about connecting Claude to Tiller**

*Where is the Tiller integration found?*
It appears among the plugins in the Claude marketplace under the name Tiller. Its page has an "Add to Claude" link.

*What does Claude get access to through it?*
According to the marketplace listing, Claude can access the transactions in the user's Tiller spreadsheet.

*Why would someone add it?*
The listing gives one purpose: a person who has transactions in a Tiller spreadsheet can put questions about their spending to Claude.

*How many tools does the Tiller plugin provide?*
Four. In the order shown on the marketplace page, they are `list_categories`, `list_spreadsheets`, `query_transactions` and `update_transactions`.

*Which of the tools have transactions in their names?*
Two of the four do: `query_transactions` and `update_transactions`. The remaining pair, `list_categories` and `list_spreadsheets`, share the prefix `list_` and name categories and spreadsheets instead.

*Are all four tools named for listing or querying?*
No. Three of them begin with `list_` or `query_`, while the fourth, `update_transactions`, begins with `update_`. It is the last tool shown on the Tiller plugin's page.